The clinical trial protocol template in the anthropics/healthcare clinical-trial-protocol skill from Anthropic gives two examples of "unexpected" adverse events. Hepatic necrosis would be unexpected by virtue of greater severity if the Investigator's Brochure (IB) or package insert referred only to elevated hepatic enzymes or hepatitis. Cerebral thromboembolism and cerebral vasculitis would be unexpected by virtue of greater specificity if the IB or package insert listed only cerebral vascular accidents.